The step 8 candidate list in Claude for Manufacturing's `supplier-quote-request` skill is a table with five columns: Supplier, ID, Approval status, Basis and Requalification. One sample row reads:

| Supplier | ID | Approval status | Basis | Requalification |
|---|---|---|---|---|
| Example Finishing | VEND-5120 | approved, single source | Plant context, Black oxide row, marked single source | none |

Every count drawn from the list (approved, not confirmed approved, single-source commodities) goes in the figures block along with the table and filter it came from.